**Which Claude Code Review setting is cheapest? Fastest?**

Quick is the answer to both questions. Of the three review levels in Claude's Code Review (Quick, Standard and Deep), Anthropic's Claude changelog describes Quick as "a lighter pass that's the fastest and costs the least". A review level controls how thorough Code Review is, so the speed and low cost of Quick come with a lighter review than the other two levels give. Quick is not the default. Standard is, so an Owner who wants the lighter pass selects Quick for the repository in Code Review admin settings.